Patch notes for an indie video game are drafted by Claude from the team's commit messages. The developer keeps adding adjectives to the prompt ("punchy", "scannable", "grouped sensibly"), and each release still needs its layout fixed by hand.

Those adjectives are abstract instructions. For consistent output from Claude, an example of the desired result is more effective than abstract instructions, so the developer should show a sample and ask Claude to follow it:

```text
Output following this example format:

<patch>
  <version>Version number</version>
  <headline>A 15-word summary.</headline>
  <fixes>- Bullet points</fixes>
  <balance>- Bullet points</balance>
</patch>

Now, write this week's patch notes using this format.
```

The sample shows tag names, order and rough length together. One exception applies: if the game's launcher needs JSON that follows a schema, use structured outputs instead, unless the task needs more flexibility than a schema allows.